The engineers who built a company's invoice agent are about to move to another project. Their director asks who will be able to fix it in six months.

In step 13 (Maintain the agent) of its playbook, Anthropic's forward deployed engineering (FDE) team recommends naming an owner for the agent before it goes live. The owner is usually the tech lead for the use case along with the lead subject matter expert (SME).

Four things are the owner's to keep current: the runbooks, the eval suite (the tests that score the agent's performance), the prompts, and the rollback procedure. Keeping them up to date allows people other than the original build team to run and change the agent. The director should therefore name the owner ahead of launch and make those four items that owner's responsibility.